Picture an agent on the Claude API that has queried a database dozens of times, with every old result and each finished block of thinking still sitting in its transcript. The developer wants that stale material dropped rather than condensed into a summary. Clearing tool results and thinking blocks according to thresholds that can be configured is what context editing provides. It keeps the current session lean, and persistence across sessions is the job of the separate memory pattern.